The 3P updates guide in Anthropic's internal-comms skill (anthropics/skills) tells Claude to pull information from available tools whenever possible when writing a Progress, Plans, Problems report. It names four. In Slack, Claude looks for team members' update posts, ideally in large channels with many reactions. In Google Drive, it looks for heavily viewed docs by critical team members. In email, it looks for messages with many responses or much relevant content. In the calendar, it looks for important non-recurring meetings, such as product reviews.